**Looking up the expiry date of the chart-created environment key**

Before scheduling a key renewal for self-hosted Claude Managed Agents on Kubernetes, find out how long the current key has left. For the environment key that the Helm charts created, the expiry is visible on a Secret in the sandboxes' namespace, `cma`, and `kubectl describe` displays it. That Secret is named `cma-environment`:

```bash
kubectl -n cma describe secret cma-environment
```

The check applies to the charts' own key, which the dispatcher reads in order to poll the server for work.